Hana runs an open-source charting project and wants separate review rules for pull requests opened by her co-maintainer and for those opened by Dependabot. She typed both names bare, and GitHub showed her "a login goes in single quotes inside a condition".

This refusal comes from Claude Approvals, the pull request check that reports who still has to approve. Its policy file writes people and bots differently inside a condition. A login goes in single quotes:

```
"pr/opened_by = 'ana-acme'"
```

A bot is written as `bot:` followed by its name, with no quotes around it:

```
"pr/opened_by = bot:dependabot"
```

Hana adds single quotes around her co-maintainer's login and puts the `bot:` prefix on the Dependabot condition. She fixes every affected condition, because any one remaining refusal keeps the whole policy file unusable.